**I skipped the programmatic access option and did the certificates by hand, so there's no setup service in my compose file. How do I swap out the tunnel token?**

Use the Claude Console. For a manually provisioned Claude Platform MCP tunnel (research preview) on Docker Compose, open the tunnel detail page and click **Rotate token**. Then, on every host, update the `TUNNEL_TOKEN` environment variable with the new token and restart the cloudflared container from the `mcp-tunnel/` directory:

```bash
export TUNNEL_TOKEN='eyJ...'
docker compose up -d cloudflared
```

Work through the hosts promptly, because the click invalidates the previous token at once, and a host whose cloudflared restarts before it has been updated cannot reconnect.